Two questions help classify code that is reachable by default: can someone who has not authenticated get to it, and does a victim have to do anything first? The first calls for judgment, since developers often intend code to be reachable before authentication; only the unintended cases should be moved behind it, in line with the developer's intention. The second separates 0-click reachability from 1-click. The Claude Security plugin's Default Attack Surface Reduction stage calls these questions the authentication axis and the interaction axis.